**Q: I'm going through my invoices after moving Claude Pro from monthly to yearly billing. How can I tell that I was credited for the partial month?**

Look at your first annual invoice. After a Claude Pro plan is switched from monthly to annual billing, the credit for unused monthly time appears on that invoice as a separate line item, so you can read it on its own row.

The credit covers the time that remained on your monthly subscription when you switched. It is applied automatically, and it goes on the first annual invoice specifically, so that is the one to open when you want to verify it.